An installed, permitted dependency can still block a Claude Code plugin from being enabled. This happens when the dependency is set to `false` in a scope that takes precedence over the scope being written to, for example off at local scope while the target is project scope. `claude plugin enable` fails in that situation. Either turn the dependency on at the scope where it is `false`, or rerun `claude plugin enable` with `--scope` naming that scope.